# A rollout diary: one week of Claude Tag events

An admin at a Claude Enterprise organization rolls out Claude Tag with the beta API and reads the Activity Feed each evening. The Compliance API is on.

**Monday.** A script sets `model` on a Slack channel that a teammate set up earlier by adding Claude, with no settings. `ccr_agent_updated` lists `default_model` and `is_virtual`. The second name isn't a setting: it reports that no setting had been stored and no Bundle attached there before this API request. A channel set up without settings by Claude's first use or by the API would show it too.

**Tuesday.** `is_virtual` appears again, for a channel where someone had picked a reply mode in Slack. That choice isn't counted as a stored setting, even though a read returns it. The starting model of a code channel, one started from another channel, is excluded in the same way.

**Wednesday.** The first setting is stored on a workspace where Claude was never used, and `is_virtual` is listed. It would be absent had connecting the workspace's Enterprise Grid set it up.

**Thursday.** Two colleagues submit credentials through setup links in claude.ai, and each submission records `ccr_agent_proxy_provisioning_link_submitted`. The approval shows as `ccr_agent_proxy_provisioning_link_enabled` and the rejection as `ccr_agent_proxy_provisioning_credential_rejected`.

**Friday.** Three secrets are replaced. The API request records `ccr_agent_proxy_credential_updated` and preserves the `id`. The secret entered by a person in claude.ai records `ccr_agent_proxy_credential_rotated` and assigns a new `id`. An `oauth2_authorization_code` credential renews automatically, recording `ccr_agent_proxy_credential_rotated` with no Bundle ID and the same `id`, as a sign-in for that credential would.